Adaptive thinking is the recommended thinking configuration for Claude Opus 4.6 on the Claude API. It is selected by setting the `type` of the `thinking` parameter:

```
thinking: {type: "adaptive"}
```

The alternative, manual thinking, uses `type: "enabled"` together with `budget_tokens`. Manual thinking is deprecated for Claude Opus 4.6, so new requests to that model should use the adaptive form.